**Update and Delete a Telemetry Destination (Claude API)**

Update a Telemetry Destination and Delete a Telemetry Destination are two Claude API operations that share one path and differ by HTTP method:

```
POST   /v1/organizations/telemetry_destinations/{destination_id}
DELETE /v1/organizations/telemetry_destinations/{destination_id}
```

The `POST` form changes the settings of a registered OpenTelemetry destination, its state, or which workspaces it covers. The `DELETE` form removes the destination, and the destination's workspace list is deleted along with it.